**`x-api-key` and `anthropic-workspace-id` on the Anthropic-managed Google Cloud offering**

`x-api-key` and `anthropic-workspace-id` are two headers that requests to Claude Models on Google Cloud (Anthropic managed) should not carry. Authentication is done with an `Authorization: Bearer` header that holds a Google access token, which makes `x-api-key` unnecessary. The workspace is identified by the workspace ID inside the URL path, in the `workspaces/{workspace}` segment, which takes over the job of `anthropic-workspace-id`.